An operations coordinator at a video agency pastes an old runbook into Slack and asks Claude to copy footage between Cloud Storage buckets. Every `gsutil` step comes back with a `401` error, and she suspects an expired login.

The tool is the problem. Her channel reaches Google through a Google Cloud connection in Claude Tag's federated agent access, where Agent Proxy swaps the connection's credential into each covered request's `Authorization` header. On the hosts in that connection's **Allowed hosts**, `gsutil` requests fail with `401` (current behavior, may change).

She should have Claude use `gcloud storage` instead. One exception applies: if the connection has **Path prefixes** for the Cloud Storage host, `gcloud storage` can't read objects in folders. For those, an admin also lists the bucket's XML API path, such as `/example-reports/`, and Claude uses the XML API.